**How can I get Claude to tell me what it already knows about me, and where it got it?**

Ask it directly in a chat. This prompt requests the full list, the origin of each item, and the status of Claude's memory, the notes Claude carries from one chat to the next when the feature is on:

```
What do you know about me that I didn't tell you in this conversation? List everything. For each item, tell me where it comes from: your memory, my standing instructions, or somewhere else. If your memory is turned off, tell me that.
```

Limiting the question to things you didn't say in the current conversation focuses the answer on outside context. Afterward, read the memory yourself in the memory section of Settings.